Suppose your credentials are kept in a secret manager that is neither AWS Secrets Manager nor Google Cloud Secret Manager. The self-hosted Agent Proxy for Claude Code fetches values on its own only from those two services. Anything else reaches it as a file on the proxy's machine: each secret is copied into a file, and an entry in the proxy's secrets file names that file with the `file:` prefix, such as `file:/run/agent-proxy-secrets/<id>`. The piece that does the copying is one you write yourself, a root script.